**Q: I administer our workspace tools. I assumed Anthropic grants its internal agents access doc by doc and channel by channel. Is that the approach?**

No. Anthropic's June 24, 2026 article "Building effective human-agent teams" says the company uses clearly defined security boundaries that apply to entire Slack workspaces, and also to meeting transcripts and doc libraries. Inside a boundary, context flows to every teammate, whether human or AI. Anthropic says this increases what both agents and humans can access and reduces confusion about what can be shared with whom. Per-item sharing keeps raising questions such as whether a channel should be public or whether an agent may see a thread, and the article says humans and agents alike find those hard to navigate. In Anthropic's view, a small number of clear, workspace-level boundaries removes that decision fatigue from daily work.